**Q: If I adopt Model Context Protocol, where do my tool definitions live, and what runs them?**

They move off your server. Model Context Protocol (MCP) takes two jobs that would otherwise fall on your own application, defining the tools that Claude can use and executing them, and shifts both to dedicated, specialized MCP servers. Take GitHub as an example. Without MCP, your server would hold the definition of each GitHub tool along with the code that runs it. With MCP, an MCP Server for GitHub takes on that burden, and your application connects to it instead of authoring those tools itself.